Getting a Linux bot into a Zoom meeting means handing the Meeting SDK a meeting number, a name to display, a password and the OBF token that lets it act on behalf of a user. In the partner-built Zoom plugin's C++ example, these go into `meetingNumber`, `userName`, `psw` and `app_privilege_token` of a `JoinParam4WithoutLogin`, reached through `joinParam.param.withoutloginuserJoin`. With `userType` set to `SDK_UT_WITHOUT_LOGIN`, the example then calls `Join` on its `IMeetingService` pointer.

```cpp
joinParam.userType = SDK_UT_WITHOUT_LOGIN;
param.app_privilege_token = obfToken.c_str();  // OBF token
SDKError err = meetingService->Join(joinParam);
```